A possible audit by Anthropic is one reason for a platform to have its eligibility records in order when onboarding customers to Enterprise Frontier Safeguards (EFS). The platform tells Anthropic that it holds the required records and that it established the customer's eligibility according to the EFS terms. It makes that statement by marking the customer's user profile as eligible.